**Archive Session Thread (Claude API beta)**

Archive Session Thread is an operation in the Claude API beta reference that archives one thread belonging to a session. It uses the POST method, and its path carries two identifiers: `session_id` for the session and `thread_id` for the thread inside that session. The path ends in the segment `/archive`.

```
POST /anthropic/v1/sessions/{session_id}/threads/{thread_id}/archive
```